An access token minted through a federation rule may last less time than the rule's configured lifetime. The cap takes the smaller of the configured value and twice the assertion's remaining validity, and never drops below 60 seconds, written as `max(60, min(this value, 2 × remaining assertion validity))`. If only 20 seconds of validity remain, the cap is therefore 60. The configured value in that formula is `token_lifetime_seconds`, exposed by the Anthropic Terraform provider's `anthropic_federation_rules` data source.